A frontend engineer at a recruiting platform is chasing video differences between candidates who interview through embedded Zoom meetings. She suspects that not every browser uses the same video technology and wants to sort her bug reports accordingly.

Her suspicion holds. According to the browser support reference in the partner-built Zoom plugin for Claude (anthropics/knowledge-work-plugins), WebRTC video in the Zoom Meeting SDK for Web is supported on Chrome for Windows, macOS, Android, iOS and ChromeOS, on Edge for Windows, and on Safari for macOS and iOS, where it covers WebKit-based browsers. Firefox does not get WebRTC video; the reference says it uses a different implementation. It also warns that some Android device models have specific limitations due to hardware variations.

She groups the Firefox reports separately and starts recording the exact device model on every Android ticket.